**Which key scopes does a script need to view and edit a Claude Tag Bundle's domain entries? Anything else that's easy to forget?**

Put an Enterprise Admin API key in `ANTHROPIC_API_KEY`. It needs `read:claude_tag` for reading entries and `write:claude_tag` for changing them. You also need the Bundle's ID, which starts with `capp_`. The easily missed step is attachment: attach the Bundle to every channel or workspace where its entries, the rules that allow or block Claude's requests to hosts, should apply. These requirements come on top of the general Claude Tag API prerequisites, and the API is in beta for Claude Enterprise organizations only. Limit who holds a key with write scope, since it can widen Claude's network access.